Two reports on one Claude eval run can show noticeably different totals with neither containing an arithmetic error. The cause is often cached tokens: a harness ledger may treat cache reads and writes unlike the API, which bills from exact token counts at the cache breakpoints. A ratio of one configuration's cost to another's, both computed the same way, survives this better than a raw figure does, and a raw figure needs the ledger's cache pricing inspected first. The accounting method in use is the billing basis.